A Rust client built with a default `anthropic-workspace-id` header sends something the Admin API will refuse. That header is what you set on the client when a Claude API key isn't scoped to one workspace, so keep it off any client meant for Admin API work. Reaching the Admin API at all from Anthropic's Rust SDK, which is in beta, also depends on an optional Cargo feature: run `cargo add anthropic --features admin`.